A design studio is closing a Slack workspace it ran for a finished side venture, and the owner wants Claude gone from it completely, installation included.

Uninstalling the Claude Tag app is the most complete way to stop it. Anthropic then deletes the same Claude data as when the workspace is disconnected: sessions and transcripts, memory, routines and artifacts, scopes (the workspace and channel entries that hold settings), and members' account links. Uninstalling also deletes the app's installation credential.

Slack Enterprise Grid adds a condition. There, the deletion applies when the app was installed on an individual workspace and is uninstalled in that workspace. If the Grid is connected to Claude and an org-wide installation also includes the workspace, Claude keeps working there and the data might not be deleted.